**`<a:prstGeom>` in PowerPoint OOXML**

`<a:prstGeom>` sets the form of a shape in PowerPoint OOXML through its `prst` attribute, and it wraps an `<a:avLst/>` child. The XML reference of the pitch-deck skill, part of the Pitch Agent plugin in anthropics/financial-services, uses several values for it. A down arrow takes `prst="downArrow"` and a chevron takes `prst="chevron"`. Rectangles, text boxes and pictures all share `prst="rect"`, while a straight connector uses `prst="line"`.

```xml
<a:prstGeom prst="chevron">
  <a:avLst/>
</a:prstGeom>
```